**Q: I put `"effortLevel": "max"` in my Claude Code settings file, expecting it to stick. Why doesn't that work?**

The `effortLevel` key doesn't accept `max`. It takes `low`, `medium`, `high`, or `xhigh`:

```json
{
  "effortLevel": "xhigh"
}
```

That key is the default for models without their own level. Per-model levels live in `modelSettings`, which doesn't accept `max` either. Ultracode, the setting that has Claude orchestrate dynamic workflows, has its own `ultracode` key.

In your user settings file, Claude Code ignores a top-level `effortLevel` for Opus 5.5, Sonnet 5.5, Haiku 5.5, Fable 5.2, and newer models. For a default covering every model, use project, local, or managed settings, or `--settings`. To keep `max` across sessions, set `CLAUDE_CODE_EFFORT_LEVEL=max` in your environment.